No connection is required for Anthropic's `litigation-legal` plugin (claude-for-legal repository) to be useful, by design. A team that later wants data from Relativity, DISCO, CLMs or email can add integration skills and leave the core architecture unchanged. Out of the box, searching messages, reading channels and finding discussions is handled by a Slack connector, while searching, reading and fetching documents is handled by a Google Drive connector. Both ship in the file `.mcp.json`.